**Checking my understanding: the workspace ID under `sources.enabled.slack_workspace` is a different kind of ID from the `T…` one Slack uses, right? I'm working with `anthropic_beta_claude_tag_slack_workspaces`.**

Right. In this data source of the Anthropic Terraform provider, `items.sources.enabled` names the settings level that `enabled` comes from, and its `slack_workspace` level holds `slack_workspace_id`. That String is the workspace's identifier, and it starts with `slws_`, the same prefix as each item's `id`. Slack's own identifier lives in `items.slack.workspace_id` and starts with `T`, such as `T0123ABCD`.

One name needs care. The data source's optional top-level argument is also called `slack_workspace_id`, but it takes Slack's identifier, as in `slack.workspace_id`, and not the workspace's `id`.